**What to have ready for the developer portal**

The developer portal at claude.ai/directory/manage, where remote MCP servers are submitted to the Claude Connectors Directory, expects some materials to be prepared before it's opened. These are the documentation URL, the privacy policy URL, and the connector's icon. An MCP App, which is a remote MCP server that surfaces interactive UI, also needs carousel screenshots for its listing.